**Most of our machines have no sensors and we haven't hooked up any connectors. Can we still use the root-cause-capa skill?**

Yes. The root-cause-capa skill in Claude for Manufacturing runs on exports alone, and scheduled files of sensor and inspection data are its designed path. A missing historian export, the file that supplies sensor history, is something the skill calls very common, because most assets are not instrumented. In that case it proceeds on inspection, production and maintenance evidence and says that sensor data was unavailable. If inspection measurements are what is missing, it runs no SPC (statistical process control) drift check and reasons from the condition as described.